A HubSpot portal holding hundreds of contacts can still report `onboarded: false`, according to the onboarding checklist in Anthropic's Small Business plugin. Relying on that value would therefore misjudge a well-stocked portal as unready for lead ranking. For this reason the plugin's `smb-onboard` skill has Claude count contacts before running `lead-triage` and treat the `onboarded` flag from `get_user_details` as nothing more than a hint about HubSpot's own guided setup.